Chat logs from a bakery's cake-ordering bot label their speakers `customer`, `bot` and `function`. The developer wants those conversations readable next to the scores in Claude Platform's hillclimb report and needs to know what labels to translate them into.

A transcript in the hillclimb state schema (v2) is a list of `Turn` objects shaped `{role, content, name?, thinking?, attachments?}`. The `role` field takes one of five values: `"system"`, `"user"`, `"assistant"`, `"tool_call"` or `"tool_result"`. So `customer` becomes `"user"`, `bot` becomes `"assistant"`, and each `function` line becomes `"tool_call"` or `"tool_result"`, depending on whether it is the request or the reply.

```json
[
  { "role": "system", "content": "You take cake orders." },
  { "role": "user", "content": "One lemon cake for Saturday." },
  { "role": "assistant", "content": "How many servings?" }
]
```

`name`, `thinking` and `attachments` may be left out.